**A 400 `invalid_request_error` after editing Claude's thinking**

Changing a thinking block from an earlier response and resending it makes the Claude Messages API answer with a 400 `invalid_request_error`. Such blocks have to return untouched, and their original order must be kept as well. The API verifies that Claude produced the block using a value you copy exactly from the previous response: the `signature` field, which sits beside the `thinking` text in a block of `type: "thinking"`.

```json
{"type": "thinking", "signature": "<copied exactly>", "thinking": "<copied exactly>"}
```